**`v1.0.0`, `v0.4.9` and `3.0.0`: which one names the release?**

Three different versions arrived together in the Claude Enterprise MCP tunnel release of December 15, 2026. The proxy image `tunnel-gateway` was at `v1.0.0`, the tunnel client image `tunnel-client` was at `v0.4.9`, and the Helm chart `tunnel` was at `3.0.0`. Image versions do not have to equal the release number. Releases are listed by chart version, which made this one release 3.0.0.